**Q: After a noisy night I've got a pile of PagerDuty incidents to resolve. I believe there's a bulk update, so I don't have to do them one at a time. Is that so?**

There is. `PUT /incidents`, with no ID in the path, does a bulk update:

```json
{"incidents":[
  {"id":"...","type":"incident_reference","status":"resolved"},
  {"id":"...","type":"incident_reference","status":"resolved"}
]}
```

For a single incident, use `PUT /incidents/{id}`, which requires the `From:` header. Its body is an `incident` object of type `incident_reference` that can set `status` to `acknowledged` or `resolved`, along with `urgency`, `escalation_level`, `assignments`, `priority`, `title` and `resolution`.

```json
{"incident":{"type":"incident_reference","status":"acknowledged"}}
```

Both endpoints are listed in the pagerduty-api skill's reference in Anthropic's claude-tag-plugins repository.